Listing lifecycle states for a cinema chain's security tool, a developer has "open" and "closed" for records that cover missing events. Two states are too few.

The records are row 10 placeholders in the Claude Compliance API's daily Security posture check. Each stands in for an Activity Feed activity that your store lacks while the Security posture endpoint shows the attestation. The transitions are:

- Replaced: an activity arrives whose `created_at` equals the placeholder's `attested_at`, compared as times, not strings. The real activity takes its place.
- Resolved: two runs in a row do not show the attestation. A run that did not read the organization, or that shows `not_evaluated`, neither counts toward those two nor restarts them.
- Reopened: the attestation shows again. Reopen the same placeholder, found by its control and `attested_at`, instead of creating a second one.